Kenji works on a mobile app and its backend at the same time, with one Claude Desktop window on each monitor. The windows look alike, and twice this week he has typed a backend request into the mobile project.

Session windows in Claude Desktop's Code tab address this. Claude Desktop v19.39161.4 (2026-12-18) gave each session window its own sidebar for switching sessions, its own split view, and a name and a color that the user can choose. Kenji opens one by choosing File > New Window, names one window for the backend and the other for the app, and gives them different colors so that a glance tells them apart. Third-party deployments, which get their models through an outside provider, did not get these additions in v19.39161.4.